To find out whether a HubSpot portal is empty, counting its contacts and deals is the right test, and reading a setup flag is not. A portal with plenty of contacts may still show `onboarded: false`, since that value only reflects whether HubSpot's guided setup was run. The flag in question is `onboarded` from `get_user_details`, and the warning against relying on it comes from the gotchas reference of Anthropic's `crm-autopilot` skill, in the small-business plugin.